Three pieces turn on server-side recovery from a policy decline by Claude Fable 5.2 (`claude-fable-5-2`) in Go: the beta method `client.Beta.Messages.New`, a list naming the fallback model (Claude Opus 4.8 below), and a beta flag. The Claude Go SDK takes the list in `Fallbacks` through the union variant `OfBetaFallbackArray`, and the flag is `anthropic.AnthropicBetaServerSideFallback2026_07_01`. Only the Claude API and Claude Models on Google Cloud (Anthropic managed) are documented for this; other platforms use client-side middleware.

```go
Betas:     []anthropic.AnthropicBeta{anthropic.AnthropicBetaServerSideFallback2026_07_01},
Fallbacks: anthropic.BetaFallbacksParamUnion{OfBetaFallbackArray: []anthropic.BetaFallbackParam{{Model: anthropic.ModelClaudeOpus4_8}}},
```